**Q: If I run an impact assessment with Anthropic's AI governance legal plugin, does it always use the same stock template?**

No. The aia-generation skill, part of the ai-governance-legal plugin in the GitHub repository anthropics/claude-for-legal, prefers your team's own format. In Step 4, "Write the assessment", it tells Claude to write the AI impact assessment (AIA) using the seed structure captured in the plugin's configuration file:

```
~/.claude/plugins/config/claude-for-legal/ai-governance-legal/CLAUDE.md
```

That seed structure is the house style learned from a reference impact assessment during the plugin's cold-start interview, its first-run setup. The skill also carries a built-in default template, but that template is a fallback, used only when no seed structure was captured.